**How many CAs can one MCP tunnel hold, and where do I see them?**

*About to replace the setup-created CA on a Claude Enterprise MCP tunnel. Is there a cap I could run into?*

There is a cap of two certificate authorities (CAs) per tunnel, and the replacement needs room for one more. An expired CA keeps counting until it's revoked.

Ask an Owner or Primary Owner to open **Organization settings > Tunnels** in claude.ai (https://claude.ai/admin-settings/tunnels), go to the tunnel's page and read the **Certificates** list. Two unrevoked entries, expired or not, mean that the tunnel is full. Get this answer before you touch the install: don't delete the stored CA until the tunnel has room for a new one.